**Q: I switched on `allowAppleEvents` in srt so a script can open links. Apps it launches still inherit the sandbox, so it's only a slight loosening, yes?**

No. On macOS, `allowAppleEvents` in Anthropic Sandbox Runtime (srt) re-enables Apple Events and Launch Services open requests. Once those are allowed, a sandboxed command can launch arbitrary applications with no user prompt, and the launched applications run outside the sandbox entirely.

For that reason, the srt README says the option "removes code-execution isolation, not just weakens it." It should be enabled only when commands inside the sandbox genuinely need to open URLs or applications, so confirm that your script really has to open those links from within the sandbox.